# Worked example: syncing a GitLab marketplace and releasing one plugin

Priya is an Owner of a Claude Enterprise organization. Her **Organization settings** use the layout with a separate **Plugins** page, and her team keeps its plugins in a GitLab repository set up as a plugin marketplace.

**Adding the source.** On the **Plugins** page she selects **Add plugins**. The choices are **Upload a file** for a plugin zip or skill file, **Create a plugin** for authoring in the browser, **Sync from GitHub**, **Sync from GitLab**, and **Browse Anthropic sources** for Anthropic's catalogs. She picks **Sync from GitLab**. To add another marketplace later, she would use **Add marketplace** on the **Marketplaces** page.

**Finding the result.** The repository now has a row under **Marketplaces**, and its plugins are listed on the **Plugins** page. They are private to her organization, since adding plugins this way doesn't publish them anywhere.

**Holding one back.** A release-notes plugin isn't finished. Priya opens the menu at the end of its row, selects **Default access**, and chooses **Not available**. The team syncs several more versions over the following weeks.

**Checking before release.** Availability belongs to the plugin as a whole, with no per-version control. When she lifts **Not available**, or grants access to additional groups, the members who gain access will be able to open earlier versions as well, including those synced while the plugin was hidden. She reads through the version history first.

**Releasing.** Back in **Default access**, her menu lists **Available** and **Added by default** alongside **Not available** and **Required**. Those two labels stand for **Available to install** and **Installed by default**. She chooses **Available**, so members in claude.ai and Cowork can install the plugin.